An online shop's product description generator runs on the Claude API. The fastest setup from its latency tuning looked fine until the last fresh run over the eval, where its quality score fell below the agreed bar. The developer considers reporting the earlier, better score.

A measured latency search handles this case with a replacement. If a chosen result fails the quality bar in the final re-run, the search takes the next configuration in its tied set, or the next eligible configuration, and re-runs that one. The same applies if it fails the limit on the second wait, a second latency measure held within a limit.

Eligible means that the configuration clears the bar, holds any limit on the second wait, and sits within the cost limit per task. The developer takes the next tied configuration and re-runs it.